**My Claude Managed Agents session hit `budget_reached` halfway through a migration. Can I just message it "keep going," or do I have to start over?**

Neither. A session paused at its budget accepts only settle events, so the usual queueing of messages doesn't apply and a nudge won't restart the work. The session is paused, though, not finished: change its budget or remove the budget, and it resumes.

If you change the budget, watch the unit. A Managed Agents budget's amount is in cents, so `"500"` means $5. The other state limited to settle events is `stop_reason: requires_action`, where the session is waiting on your client.